**For a Claude design system, I assume our brand guidelines PDF is all I should upload. Old decks would just be clutter, wouldn't they?**

Add the decks too. Files that show your brand in use, such as finished decks and product screenshots, give Claude more to work from than a guidelines PDF by itself. The card you want is Upload brand files, which suits a brand kept in files like logos, fonts, a guidelines PDF, a token file, or a few finished slides or screens. Add the files first, then choose Create design system, and Claude writes a first draft from them. Design systems are in beta on Pro, Max, Ultra, Team and Enterprise plans and aren't available on Free.